**Why a very long Claude conversation consumes more of the usage limit**

A Pro, Max, Ultra, Team or Enterprise user may see more of the usage limit spent during an extended conversation with Claude. That is expected when the conversation has grown long enough to approach the context window limit, so that Claude begins summarizing earlier messages to make space. The mechanism, which requires code execution to be enabled, is automatic context management, and longer conversations that set it off take a larger share of the limit.